**Asked what a permit requires, our Claude Sonnet 5.5 assistant answered from memory even though search was right there. Where do I start?**

Start with what your prompt already says. On chat and knowledge-work tasks, Claude Sonnet 5.5 sometimes answers from training knowledge when a web search would catch details that have changed, such as what is allowed, required, or charged. The fix has two steps:

1. Remove language that discourages tool use, such as "minimize tool calls" or "only use tools when strictly necessary."
2. If your product gives the model a search tool, tell it in the system prompt to use that tool to check specifics that may have changed since training, even when it feels confident.

Research and support products are affected most, since their answers depend on current details.